**Q: I heard the MultiVI pipeline in the bio-research plugin always trims my ATAC data to the top 50,000 peaks. True?**

Not always. In `analyze_multiome`, from the MultiVI reference of the scvi-tools skill (bio-research plugin, anthropics/knowledge-work-plugins), the trim happens only when the peak count exceeds `n_top_peaks`, whose default is 50,000:

```python
sc.pp.filter_genes(adata_atac, min_cells=10)
adata_atac.X = (adata_atac.X > 0).astype(np.float32)

if adata_atac.n_vars > n_top_peaks:
    peak_acc = np.array(adata_atac.X.sum(axis=0)).flatten()
    top_idx = np.argsort(peak_acc)[-n_top_peaks:]
    adata_atac = adata_atac[:, top_idx].copy()

adata_atac.layers["counts"] = adata_atac.X.copy()
```

Peaks seen in fewer than 10 cells are filtered out first, and accessibility is binarized to 0 or 1. If too many peaks remain, `np.argsort` finds those with the highest summed accessibility across cells. The result is stored in `layers["counts"]` either way.